The scope of zero data retention (ZDR) for end customers, the customers of a company building on Claude, is set by the platform:

| Platform | Scope of ZDR |
| --- | --- |
| Claude Platform | Applies to a workspace |
| Claude Platform on AWS | Applies to a workspace |
| Claude Models on Google Cloud (Anthropic managed) | Applies to a workspace |
| Amazon Bedrock | Applies to a whole AWS account |
| Claude Models on Google Cloud (Google managed) | Can cover a whole Google Cloud project |
| Microsoft Foundry | Can cover the whole subscription |

The two Google Cloud offerings differ, so check which one you use.